**Q: We have a style-check script in our repo, and I'd love for it to run every time Claude Code writes or edits a file. What does the config look like?**

Register a command hook on `PostToolUse`, the event that fires after a tool call, with a matcher for the Write and Edit tools. This configuration runs `check-style.sh` from the project's `.claude/hooks/` directory:

```json
{
  "hooks": {
    "PostToolUse": [
      {
        "matcher": "Write|Edit",
        "hooks": [
          {
            "type": "command",
            "command": "${CLAUDE_PROJECT_DIR}/.claude/hooks/check-style.sh",
            "args": []
          }
        ]
      }
    ]
  }
}
```

The matcher `Write|Edit` covers either tool. `${CLAUDE_PROJECT_DIR}` stands for the directory the session started in, so Claude Code finds the script no matter what the working directory is when the hook runs.